Long documents go in and short abstracts come out at a patent-search service, so its developer needs the ceiling on incoming tokens separately from the one on outgoing tokens. Her data model has three fixed columns, and she isn't sure how Claude Platform reports these numbers.

The Rate Limits API, part of the Admin API, gives each rate limit group a `limits` list of `{type, value}` pairs. `type` identifies the limiter and `value` is the configured limit. A model group's list looks like this example:

```json
"limits": [
  { "type": "requests_per_minute", "value": 4000 },
  { "type": "input_tokens_per_minute", "value": 10000000 },
  { "type": "output_tokens_per_minute", "value": 800000 }
]
```

She selects the pair whose `type` is `input_tokens_per_minute`. Those three names are not the only limiters: a batch group can report `enqueued_batch_requests`, so storing pairs by `type` fits better than fixed columns.